A customer-support console marks each operator action as "delivered" once it reappears in the agent's activity feed. Two actions sometimes spin forever: pressing Stop after spending hit its cap, and approving a tool call late.

The Claude Managed Agents event stream echoes user-sent events back: `user.message`, `user.interrupt`, `user.tool_confirmation`, `user.tool_result`, `user.custom_tool_result` and `user.define_outcome`. There are two exceptions, and they match the symptoms. A `user.interrupt` sent while the session is paused at its budget is accepted and ignored, and it never appears. A `user.tool_confirmation` for a call that closed first is not echoed either.

The console should not wait for an echo in those cases. A budget pause is visible through `session.status_idle`, whose `stop_reason` tells why the agent stopped, so the Stop button can skip the wait while that pause lasts.